**Is there a tool in the Anthropic API that lets my agent use a web browser?**

Yes. It is called the browser use tool, and its identifier is `browser_toolset_20260801`. It is offered for Anthropic API accounts as a client toolset, which here means that the browser actions are not run by Anthropic. Your application hosts the browser, and the toolset lets your agent do two things in it: read what is on a page and act on that page. The agent works within the viewport of that hosted browser, and the browser itself remains in your environment.